**Q: I assumed I could grab the media stream right after initializing the Zoom Video SDK for Web, before joining. That should work, right? I keep getting undefined.**

No, that order won't work. In the Zoom Video SDK for Web, `getMediaStream()` only works after `join()` has completed, because the stream object is not available until the session is joined. An earlier call returns undefined, which matches what you are seeing.

The Zoom plugin's video-sdk/web skill, in Anthropic's knowledge-work-plugins repository, lists this among the most common problems, and its fix is short: "Call AFTER join() completes". The skill's 5-step pattern reflects the same order, placing "Join session" as step 3 and "Get stream" as step 4. Wait for the join to finish, then request the stream.